**Making MCP tunnel setup run again under Argo CD**

Getting setup to run again for an Argo CD install of a Claude Enterprise MCP tunnel takes a value change followed by a full sync. An install that brings its own certificate authority has a third step, restoring the value after the sync. The value is `setup.skip`: use `setup.skip: false` before the sync, and return it to `true` in the own-CA case. Research preview tunnels must be on release 3.0.0 or later.